**Q: What does `requires_action` mean on an idle event? Is the agent finished, or is it stuck on me? This is a Managed Agents session with async tools.**

It's waiting on you. In Claude Managed Agents (beta, header `managed-agents-2026-04-01`), a `session.status_idle` event whose `stop_reason.type` is `requires_action` means a call waits on your client, for instance a custom tool whose result you haven't sent. The turn isn't over, so keep reading the stream. A simple Python client exits on any other stop reason, or on `session.status_terminated`:

```python
match event.type:
    case "session.status_idle":
        if event.stop_reason.type != "requires_action":
            print(f"Session idle: {event.stop_reason.type}")
            break
    case "session.status_terminated":
        break
```

That block goes inside `for event in stream:`. The output `Session idle: end_turn` shows that the turn is over.